**Matter tools and contract tools in LawVu for Claude: a comparison**

LawVu describes itself as the legal operating system for in-house corporate legal teams, a single platform that unites matter management, contract lifecycle management, spend, intake, documents and a knowledge base. Two of those areas, matters and contracts, each have their own family of tools in LawVu's integration for Claude, and the two families largely mirror each other.

| Action | Matters | Contracts |
|---|---|---|
| Create a record | `create_matter` | `create_contract` |
| Retrieve a record | `get_matter` | `get_contract` |
| Get the creation schema | `get_matter_creation_schema` | `get_contract_creation_schema` |
| Join a record | `join_matter` | `join_contract` |
| Add a status message | `add_matter_status_message` | `add_contract_status_message` |
| Delete a status message | `delete_matter_status_message` | `delete_contract_status_message` |

The matter side goes further in two places. Legal notes appear as `create_matter_legal_note`, paired with `delete_legal_note`. Conversations have four tools of their own, all named for matters: `create_matter_conversation`, `create_matter_conversation_message`, `delete_matter_conversation` and `delete_matter_conversation_message`.

Six further tools in LawVu's list carry neither "matter" nor "contract" in their names. `get_article` and `list_articles` deal with articles, and `create_task` handles tasks. The remaining three are `add_field_option`, `get_my_profile` and `explain_tool`.